The price sheet for Claude Opus 4.6 has five token rates, each per million tokens (MTok), plus one discount:

| Item | Rate |
| :---- | :---- |
| Input | $5 / MTok |
| Output | $25 / MTok |
| 5-minute cache write | $6.25 / MTok |
| 1-hour cache write | $10 / MTok |
| Cache read | $0.50 / MTok |

The three cache rates belong to prompt caching. Requests that go through the Batch API receive a 50% discount on input and output.